**I've assumed that when the API refuses to delete External Storage, nothing has changed and I can safely walk away. Is that always true for `anthropic_beta_external_storage`?**

Not always. For storage whose status is `draining`, a refused delete can still begin a removal, and that removal cannot be undone. The Anthropic Terraform provider reports this through the read-only attribute `status.draining.removal_started` on the `anthropic_beta_external_storage` resource: once a delete has started removing the storage, it is true. At that point, running another destroy finishes the removal. After a failed destroy on `draining` storage, check that attribute to learn whether the irreversible removal has already begun.